Cleaning out a shared drive, the new IT lead at a museum finds the archive used to install its exhibit-label agents. The release number in the archive's name is lower than 0.13.0. He asks whether he has to climb through every version to reach 0.20.0.

He doesn't need to install the releases in between. Self-hosted Claude Managed Agents can be upgraded to the current release from any earlier one. A starting point earlier than 0.13.0 does add one task: he must also follow `CHANGELOG.md` in the 0.13.0 archive. That means obtaining the 0.13.0 archive to read the file, even though 0.13.0 isn't his destination.

Those instructions come on top of the other required changes, such as the ones for 0.14.0 or earlier and 0.15.0 or earlier. A deployment already on 0.13.0 or later skips this task.